# Porting Notes: Moving Managed Agents Session Code from Python to Other SDKs

Claude Managed Agents session operations (retrieve, list, update, archive, delete) are in beta under the header `managed-agents-2026-04-01`. The beta covers the Claude API, Amazon Bedrock, Claude Platform on AWS, and Claude Models on Google Cloud (Anthropic managed). When session code moves from one SDK to another, the field spellings need attention.

Take this Python call as the starting point. It gives a session the agent toolset plus a Linear MCP server. The session has to be `idle` with no open workflow run, and both arrays replace whatever was there before.

```python
client.beta.sessions.update(
    session.id,
    agent={
        "tools": [
            {"type": "agent_toolset_20260401"},
            {"type": "mcp_toolset", "mcp_server_name": "linear"},
        ],
        "mcp_servers": [
            {"type": "url", "name": "linear", "url": "https://mcp.linear.app/sse"}
        ],
    },
)
```

Translate names with this table:

| Base name | Java, PHP | C# | Go |
| --- | --- | --- | --- |
| `mcp_servers` | `mcpServers` | `McpServers` | `MCPServers` |
| `allowed_domains` | `allowedDomains` | `AllowedDomains` | `AllowedDomains` |
| `blocked_domains` | `blockedDomains` | `BlockedDomains` | `BlockedDomains` |
| `initial_events` | `initialEvents` | `InitialEvents` | `InitialEvents` |

The first row is the one most easily mistyped, because C# and Go capitalize the acronym differently. Both of those languages also write `Tools`, `Model`, `System` and `Skills` with a capital letter. Ruby has a spelling of its own: `system` is written `system_`.

The last row matters for session creation code. A session that is created without `initial_events` begins in the `idle` status and waits for input. If a port drops that field by accident, the new session will sit in `idle` until something is sent to it.